**Comparison: triage, attack surface analysis and pull request review in the Claude Security plugin**

On Nov 24, 2026, Anthropic's changelog listed three new beta capabilities for the Claude Security plugin for Claude Code. They differ in what they examine and in whose usage they draw on.

| Capability | What it works on | Counts toward |
|---|---|---|
| Triage | Findings you already have | Your usage, per run |
| Attack surface analysis | A repository | Your usage, per run |
| Pull request review | Pull requests in GitHub Actions | The account that owns the job's credential |

Triage starts from the output of your existing scanners, supplied as a SARIF file. The plugin checks the findings one by one and hands back those it judges valid, sorted in fix order.

Pull request review has infrastructure requirements of its own. It runs through the plugin's GitHub Action, and that Action requires a GitHub-hosted Linux runner on GitHub.com together with Claude API access or a third-party provider. A Claude subscription can't be used to sign the Action in.

Anthropic's cautions also differ. For triage, the advice is to check the findings that the plugin rejects and to supply only a list from a source you trust. For pull request review, the advice is to use it only where you trust everyone who can push, since text or code in a pull request can steer the scan, have it run that code, and use the job's credential. Anthropic adds that review results in a public repository can disclose a live vulnerability.